The bar chart pattern in the build-dashboard skill, found in the data plugin of Anthropic's knowledge-work-plugins repository, limits grid lines and `formatValue` tick formatting to the value axis. That axis is x when the chart is horizontal and y when it is vertical; the other axis gets no grid and an empty `ticks` object. The tooltip finds a bar's value by reading `context.parsed[isHorizontal ? 'x' : 'y']`.

```javascript
x: {
    beginAtZero: true,
    grid: { display: isHorizontal },
    ticks: isHorizontal ? {
        callback: function(value) {
            return formatValue(value, options.format || 'number');
        }
    } : {}
},
```